**An instruction written for "this stakeholder group"**

"Analyze how market changes will impact this stakeholder group. Provide specific impacts and recommended actions. Format with clear sections and priorities." These three sentences name no particular group, and the identical wording goes to every stakeholder group analyzed. They are the shared prompt of the parallelization example in Anthropic's Claude Cookbook notebook "Basic workflows", published December 19, 2024, where independent LLM calls run concurrently. The Python function that reuses the prompt across inputs is a demonstration sample and not production code:

```python
def parallel(prompt: str, inputs: list[str], n_workers: int = 3) -> list[str]:
```